A finance student named Priya is taking a course on reading price charts. Her assignment asks her to apply the standard indicators from class to a cryptocurrency, and she wants to know which of them she can work with through Claude.

The CoinMarketCap plugin in the Claude marketplace is relevant here. Its listing says that CoinMarketCap MCP, the toolset behind the plugin, supports technical analysis, and it names four methods: moving averages, MACD, RSI and Fibonacci levels. Priya can compare that list with her syllabus. If the assignment calls for RSI alongside moving averages, both are named. If it asks for MACD or Fibonacci levels, those appear as well. To begin, she would use the "Add to Claude" button on the CoinMarketCap listing.